Claude Docs and Claude Slides were launched by Anthropic on September 16, 2026, the day it announced the merger of Claude Cowork and chat. Docs is for writing documents with Claude, and Slides is for presentations that Claude drafts. On the same date Claude Design, built for visual work, began working inside Claude conversations. All three were in beta on paid plans, and Enterprise admins choose when to turn them on.